**Worked example: one request through the self-hosted Agent Proxy**

Anthropic announced the beta of the self-hosted Agent Proxy for Claude Code on December 18, 2026. This example follows a single request in a hypothetical organization that has deployed it.

*The setting.* The organization runs Claude Code on self-hosted runners, which are runners that it hosts itself. It also has an internal API that accepts calls only when they carry the organization's credentials. In its own network, it runs the Agent Proxy, a Linux program placed between the Claude Code sessions and the services that the sessions call.

*Step 1.* A Claude Code session needs something from the internal API and makes a request, which goes to the Agent Proxy.

*Step 2.* The proxy checks the request with Anthropic's servers. This check applies to each request, so a second call from the same session is checked as well.

*Step 3.* Suppose that the request is allowed. The proxy then adds the organization's credentials to it. Allowed requests are the ones that receive credentials.

*Step 4.* The request, now carrying credentials, continues to the internal API.

Two locations are involved in this path. The proxy program runs in the organization's network, and the check on each request is made with Anthropic's servers.